A product manager at an insurance software vendor has one week to draft a testing plan for the next model release, and he wants a short list of what a good plan includes.

Anthropic's article "How to evaluate new models" studied six teams (Optiver, Rogo, Deloitte, Walleye Capital, Factory, and Box) and reports four practices among them. First, they build evals, their own tests of a model, from real work. Second, they run every effort setting, the control that determines how much a model reasons, checks, and explores before it answers. Third, they score speed, cost, and consistency next to accuracy. Fourth, they keep checking the eval itself. His plan can take these as its four headings: real tasks, all effort levels, measures beyond accuracy, and an ongoing review of the test.